Priya is in her first month as an associate at a buyout fund, and a partner has asked her to find out how healthy a software target's subscription revenue really is. She wants to know whether Anthropic has published anything for that kind of review.

The `anthropics/financial-services` GitHub repository, titled Claude for Financial Services, has a slash command for it called `unit-economics`. It belongs to the private-equity vertical plugin, a bundle of skills, slash commands and data connectors for that line of work. The definition is in `plugins/vertical-plugins/private-equity/commands/unit-economics.md`, where the description line reads:

```
description: Analyze unit economics (ARR cohorts, LTV/CAC, retention)
```

Those three topics match the partner's question, so Priya opens that file. The repository's README states that nothing in it constitutes investment advice and that outputs are drafts for review by a qualified professional.